**How a per-cell prediction score is obtained**

A confidence value for every query cell comes from the highest of its prediction probabilities. In scANVI label transfer, as the scvi-tools skill in Anthropic's knowledge-work-plugins repository (bio-research plugin) demonstrates it, that maximum is stored as the prediction score:

```python
adata_query.obs["prediction_score"] = soft_predictions.max(axis=1)
```

Here `adata_query` is the dataset being annotated, and `soft_predictions` holds the probabilities that the query model returns from `scanvi_query.predict(soft=True)`. The cell type labels themselves come from the same method with no argument, `scanvi_query.predict()`.